Choosing who receives a legal hold decides whether preservation is defensible or open to a gap argument, and scope carries risk both ways: operational burden if too broad, spoliation risk if too narrow. That is the view of the Litigation Counsel plugin (`litigation-legal`) in anthropics/claude-for-legal. Candidate custodians come from `matter.md` `internal_owners` plus common roles (business lead, HR partner for employment matters, CISO for data matters). Notices go to each one on a configured house template, falling back to a default. The `/legal-hold` skill marks both scope and custodians `[SME VERIFY]`.